**Why `worker.id` shows up twice in a lead's config**

The repetition is deliberate. A research lead in Claude Managed Agents (beta) can delegate by spawning subagent threads or by starting a workflow run, and the cheap worker is meant to do the reading in both cases. The two routes are configured independently, so each names its agents and decides on inline agents for itself. In Python, with `worker` created beforehand:

```python
threads = {"type": "enabled", "predefined_agents": [worker.id, {"type": "self"}],
           "inline_agents": {"type": "disabled"}}
runs = {"type": "enabled", "predefined_agents": [worker.id],
        "inline_agents": {"type": "disabled"}}

multiagent = {"type": "multiagent_20261001", "subagents": threads, "workflows": runs}
```

The keys that hold these settings are `subagents` and `workflows`.